**Typing out cURL headers every time gets old. Can the `ant` CLI send Claude a prompt straight from my terminal?**

It can, through `ant messages create`, which makes a Claude Messages API request using flags for the model, the token limit and the message:

```bash
ant messages create \
  --model claude-opus-5-6 \
  --max-tokens 1000 \
  --message '{
    role: user,
    content: "What is a good first project for learning SQL?"
  }'
```

Look at the `--message` value. The keys `role` and `content` have no quotes around them, and neither does the role value `user`, while the content text sits in double quotes. The flag is spelled `--max-tokens`, with hyphens. When the request finishes, the CLI prints the JSON response to your terminal.